Every analyst on Rosa's team writes up stock pitches differently, which makes her Monday meeting slow. The idea-generation skill in Anthropic's anthropics/financial-services repository tells Claude to present each idea that passes a screen in one format, under this heading:

```
[Company Name] — [Long/Short] — [One-Line Thesis]
```

A table follows with a value and a comparison to peers for market cap, EV/EBITDA (NTM), P/E (NTM), revenue growth, EBITDA margin and FCF (free cash flow) yield; NTM means next twelve months. The thesis comes next in 3-5 bullets covering why the stock is mispriced, what the market is missing, and the catalyst to realize value. Key risks state what would make the idea wrong. Suggested next steps close the write-up, such as a full model, deep-dive diligence or an expert call.